Keeping Claude's view of its email tools matched to the tools that are actually available is the purpose of dynamic tool discovery, in which tools are found while an application runs. The marketplace listing for Claude's Spark plugin describes this design: discovery takes place when Spark Desktop is running. Spark is the plugin that links Claude to a user's email, calendars, meetings and contacts.